**Finding the Claude Code hook event for a config source, load reason or directory origin**

Configuration sources in Claude Code hook matchers are `user_settings`, `project_settings`, `local_settings`, `policy_settings` and `skills`, and a hook narrowed to one of them goes on `ConfigChange`. The load reasons `session_start`, `nested_traversal`, `path_glob_match`, `include` and `compact` belong to `InstructionsLoaded`. If the question is how a directory was added, by `slash_command` or by `register_repo_root`, the event to filter is `DirectoryAdded`.